A team sends easy turns to an older, cheaper Claude model and notices that those turns run without the newer model's reasoning, although the history was replayed unchanged. The older model cannot read the newer model's `thinking` blocks, so the Claude API leaves them out. This loss is separate from a prefix break, where earlier content was edited, and only a change in routing addresses it. In the response for the older model's turns, preserved thinking labels the dropped blocks `model_binding_mismatch`.